Cost does not drop out of a trade study just because the ERP figure cannot be reached. A supplied estimate or a document can provide the price instead, cited with where it came from, so that the cost criterion still receives a score. That is how Claude is told to handle missing ERP cost by `trade-study-report`, the skill in Anthropic's Claude for Manufacturing plugin that produces scored design comparisons and decision memos.